An IT administrator named Tomasz is summarizing a week-old Claude session for his manager. One turn has no text, and his draft says, "Nothing was ever saved for this turn." That sentence claims more than he knows.

He read the transcript through the Compliance API endpoint `GET /v1/compliance/apps/sessions/local/{local_session_id}/messages`, which returns one local session's messages. The empty turn has `provenance.type` set to `content_unavailable` and `reason` set to `not_captured`. That reason means the content was not captured for compliance retrieval. It does not prove that no record was stored, because content that the storage layer's access policies withhold also reads `not_captured`. While a turn is recent, such withheld content can read `not_yet_available` instead.

Tomasz should reword the line to say that the endpoint could not return the turn's content and reported `not_captured`, without concluding that no record exists.